Members of Kofi's study group keep typing "Hey Claude, ..." in their Discord channel instead of picking the bot from the @ autocomplete, and the bot ignores them. Kofi wants that greeting to work as a summons.

The Discord plugin for Claude Code handles this with `mentionPatterns` in `~/.claude/channels/discord/access.json`. It is an array of regular expressions, matched case-insensitively, and a match counts as a mention of the bot:

```jsonc
"mentionPatterns": ["^hey claude\\b"]
```

Because case is ignored, both "Hey Claude" and "hey claude" at the start of a message qualify. In channels with `requireMention: true`, a pattern match triggers the bot just as a structured @mention or a reply to one of its recent messages does. Kofi can also set the list from his session with `/discord:access set mentionPatterns` followed by the array.